# Worked example: interpreting cache usage across four agent turns

An agent on the Claude API uses prompt caching with a `cache_control` breakpoint that advances as the conversation grows. The illustrative numbers below come from the `usage` object of four consecutive responses.

| Request | `cache_read_input_tokens` | `cache_creation_input_tokens` | `input_tokens` |
|---|---|---|---|
| 1 | 0 | 30,000 | 20 |
| 2 | 30,000 | 1,200 | 20 |
| 3 | 31,200 | 900 | 20 |
| 4 | 0 | 38,000 | 20 |

**How large was request 3?** The answer is not 20 tokens, because `input_tokens` excludes anything read from or written to cache. Adding the three fields gives 20 + 900 + 31,200 = 32,120 tokens. For the same reason, an agent several hours into a task can show 4K `input_tokens` while its cached history is much longer.

**Are requests 2 and 3 healthy?** They are. Reads equal the whole earlier prefix and climb from 30,000 to 31,200. Writes are small, about the size of the previous assistant output together with the new input. The uncached count is only the tail beyond the last breakpoint.

**What happened at request 4?** Reads dropped to zero and the full conversation was written again. In this scenario the developer diffs the payloads of requests 3 and 4 and finds the shared portion byte-identical. The turn between them, however, appended 26 positions, counted after collapsing each run of parallel tool calls into one. The cache's lookback window, the range in which it can find the previous entry, is 20 blocks. A turn that adds more than 20 positions moves that entry out of range. While turns keep that shape, each request rewrites the entire conversation and a diff reveals nothing.